Lucia has a status check repeating every 10 minutes in Claude Code. She then hands Claude a large refactor that takes most of an hour, and she braces for a pile of queued checks afterward. Only one arrives.

Session-scoped scheduled tasks, the prompts Claude Code repeats inside a session, don't catch up on missed fires. If a task's time passes while Claude is busy with a long-running request, it fires once when Claude becomes idle, not once per missed interval.

Time spent with the session shut down isn't made up either. If Lucia exits and later runs `claude --resume`, the restored recurring task doesn't fire for the runs it missed. Its next run is the first one due after she resumes, and jitter, the deliberate start delay on recurring tasks, applies to that run.